"Respond to a compromised MCP tunnel" is the Claude Enterprise procedure that takes over when a cluster, a host, or an Owner's account could be exposed. For a research preview tunnel whose page says "Use connect tokens for this tunnel" or shows a **Beta token**, it comes second. An Owner first revokes each active Tunnels API key on the **Tunnels** page. The procedure includes the check of each tunnel as one of its parts.